Sixteen KiB is the largest JWT that Workload Identity Federation on Claude Platform will take in exchange for a short-lived Anthropic access token. An identity provider that packs many claims into its tokens has to stay within that size. A small token still needs the subject (`sub`), issued-at time (`iat`) and expiry time (`exp`) claims, because all three are required. These constraints apply to the value of the `assertion` field in the token exchange request, `POST /v1/oauth/token`.